The `system` parameter of the Claude Messages API can carry an instruction asking Claude to reflect between tool calls while adaptive thinking is on. An inventory agent written with the Python SDK for `claude-opus-5-6` uses this prompt:

```python
SYSTEM = (
    "After each tool result, reflect on what it shows and "
    "plan your next step before you act."
)
```

The string goes to `client.messages.create` as `system=SYSTEM`, next to `thinking={"type": "adaptive", "display": "summarized"}` and the `tools` list.